A frontend developer at a Claude Enterprise insurer is building a table that shows a label for how each staff group receives a company add-on. His code maps a fixed set of values to labels and throws an error on anything else.

The value to read is `installation_preference`, found in each setting returned by the Plugins API's List Plugin Installation Settings endpoint (`GET /v1/organizations/plugins/{plugin_id}/installation_settings`). It states the setting that the target, meaning the whole organization or one RBAC Group, holds for the Plugin. Four values are named:

- `required`
- `auto_install`
- `available`
- `not_available`

The set is not closed. When the stored value is one that the API does not yet name, it is returned as stored. His mapping needs a fallback branch, such as displaying the raw string, so an unfamiliar value does not break the table.